**Q: If a teammate switches the Anthropic Terraform provider's `organization_id` and credentials to a different organization, the provider always catches it, doesn't it?**

A: Not always. The run normally stops with `Resource belongs to another organization`, but the provider can't make that check in three cases:

- when `organization_id` is set to `unchecked`
- for RBAC (role-based access control) groups and their members
- for a resource that an earlier version created and that nothing has updated since

In those cases, Terraform can plan to create the resource again in the new organization instead of stopping.